In a smart home voice app, Claude answers a request such as "dim the kitchen lights" by calling a device control tool. The app's handler also grabs a sentence from each reply to read aloud, and it throws an exception whenever that sentence is missing. The developer is preparing the Messages API code for Claude Opus 5.6.

Because the model delivers its answer through a tool, the code has to handle responses that contain no text. Treat a reply that holds the tool call and no text as a normal case: run the tool, and skip the spoken sentence or supply the app's own confirmation. This step applies whichever model the app starts from, including Claude Opus 5.5 and Claude Sonnet 5.6. Include a reply without text among the cases that you test before production traffic moves to `claude-opus-5-6`.